**The reasoning behind a null `urlPolicy`**

`urlPolicy: null` in the TypeScript SDK, like `url_policy=None` in the Python SDK, tells Claude's beta browser toolset to turn down every `navigate` call to a URL. The rule guards against a configuration mistake. A `null` or `None` that your code reads from its settings and hands to the toolset can't leave URLs unchecked by accident. TypeScript's `undefined` gets no such treatment, since it leaves the option unset. In the example, `MyBrowser` is your driver subclass and `backend` is the object it uses to run the browser.

```typescript
const browser = new MyBrowser(backend, { urlPolicy: null });
```